Desktop Commander, the Claude extension for local files and terminal access, includes four search tools. `start_search` begins a search, `get_more_search_results` fetches further results, `stop_search` ends a search, and `list_searches` shows the searches. These names appear in the tool list on its Claude marketplace listing alongside its file, process and configuration tools.